Reviewing a colleague's ticket, security engineer Dana sees a request to approve a shared gateway machine so that developers can hop through it to their workstations from Claude Desktop. The ticket calls the gateway "pass-through only".

Listing the gateway allows more than passing through it. Claude Desktop 3.1623.0 or later checks jump hosts (bastions) against `sshHostAllowlist`, the same list that names the hosts allowed for SSH remote sessions. Users can start a session on any host in that list, and the session receives the organization's inference credential, where Claude Desktop passes one.

Dana's test for the ticket is therefore whether she would also let users run sessions on the gateway. She should list only jump hosts that pass that test. If the gateway stays unlisted, connecting or reconnecting through it fails when it is one of the jump hosts that Claude Desktop checks.